A "dropped" change is one that a measured latency search on a Claude API workload has ruled out after measuring it alone. Three findings lead there: it fails the quality bar by more than the noise, it fails the limit on the second wait by more than the noise, or it made the thing it targets measurably worse. The second wait is a latency measure other than the chosen one. Like the other statuses, "kept" and "can't tell", this one comes with a one-line reason.